Wei Ling wanted to stop employees at her engineering firm from attaching their own scripts to Claude sessions. She flipped the broadest switch she could find, and the next day her own prompt log was empty as well.

She had set `disableAllHooks` in the devices' Claude Code managed settings for Claude Desktop on 3P (third-party). Hooks run at set points in a session, and at that level the key turns off plugin hooks and the administrator's managed hooks.

To keep her own, she removes it and turns off user hooks instead:

```json
{
  "parentSettingsBehavior": "merge",
  "allowManagedHooksOnly": true
}
```

Hooks under the managed settings' `hooks` key keep running. `allowManagedHooksOnly` also stops hooks of plugins that Claude Desktop delivers, but those of a plugin that the same managed settings install and turn on keep running. `parentSettingsBehavior` keeps a device's first managed settings from replacing Claude Desktop's policy, including the sandbox.